"Where do I get the key?" asks the developer of a comic-book scripting app. A stronger model's plot guidance arrives scrambled, and she plans to unscramble it before sending the next chat turn.

No key is needed. With the advisor tool on the Messages API (beta, header `advisor-tool-2026-03-01`), the fast executor model gets guidance from an advisor model in an `advisor_tool_result` block. An advisor such as `claude-opus-5-6` returns it encrypted. The application's job is to send every such block back exactly as received, and the server decrypts the advice for the executor. Plaintext advice, for instance from `claude-opus-4-8`, follows the same rule: return it unchanged.

With the Python SDK, she appends the whole assistant content to the history:

```python
messages.append({"role": "assistant", "content": response.content})
messages.append({"role": "user", "content": "Now script page two."})
```

The `messages` list then goes into the next `client.beta.messages.create` call.